**`inferenceModelPricingEnabled` and the status line**

`inferenceModelPricingEnabled` interacts with the status line in Claude Desktop on third-party (3P). The status line is the organization's own text above the message box, turned on with the `sessionStatusLine` key. On Claude Desktop 4.16336.0 or later, when `inferenceModelPricingEnabled` is on as well, the status line replaces the built-in "Session cost (estimate)" line that otherwise appears above the message box.